A typo in a service account's name has annoyed the infrastructure team at a crop-forecasting company for months. Fixing it looks like a one-character edit, but a federation rule targets that account, and in the Anthropic Terraform provider a rename replaces the service account instead of editing it.

To correct the name of an account that a federation rule targets, the team works in this order:

1. Add `lifecycle { create_before_destroy = true }` to the service account.
2. Turn off deletion protection with `deletion_protection = false`, and apply only that change.
3. Correct the name and apply.
4. Restore `deletion_protection = true` and apply once more.

The first step sets the order of the replacement. With `create_before_destroy`, Terraform creates the correctly named account and updates the federation rule first, and it archives the misspelled account only afterward.